Among the abilities of a Console Admin API key is read access to the IP allowlist of its Claude Console organization. The key, a stored secret that starts with `sk-ant-admin01-` and belongs to the organization, reads the list through Admin API endpoints. Those endpoints are in beta, a status to keep in mind when building on them.